**Triage guide: three situations where an Admin API key is the wrong request**

People often ask a platform team for "an Anthropic admin key". An Admin API key is the credential for APIs that manage and report on an organization, such as the Admin API and the Compliance API. These three situations call for something else.

**The requester wants Claude to answer prompts.** Sending a message, or working with Files or Managed Agents, takes a Developer API key. The name differs in the interface: the Claude Console calls it an "API key" and lists it on the **API keys** page. Admin credentials won't substitute, since an Admin API key can't call Claude and a token scoped only to `org:admin` can't either.

**The requester works on a cloud platform.** Claude Platform on AWS and Claude Models on Google Cloud (Anthropic managed) each have their own credentials. Use those in place of an Admin API key.

**The requester has an individual Claude Console account.** Such an account can't create an Admin API key. Using the Admin API starts with setting up an organization.

If none of these applies, ask where the organization is managed. For a Claude Console organization at `platform.claude.com`, a program can use either a Console Admin API key or a token with the `org:admin` scope, and each of them reaches the whole organization. For a Claude Enterprise organization at `claude.ai`, the credential is an Enterprise Admin API key, whose scopes determine what it reaches.